**Q: I'm new to Anthropic's Small Business plugin and never told it where I'm based. What happens when I run a skill? Could it just guess from the fact that I use Xero?**

Guessing from the vendor is forbidden. The plugin's currency and locale rule says a Xero org is not automatically Australian and a QuickBooks company is not automatically American; the skill must read the ledger record or ask.

When the stored locale fields (country, currency, financial year end) are absent, the skill is told to ask once, in one question: "Which country is the business in, and what currency do you invoice in?" Your answer is stored in the `## Business context` block so it is never asked again. If you are mid-task and would rather store it later, the skill should use your answer for the session and not hold up the deliverable.